An Enterprise Admin API key with the `write:claude_tag` scope is required to change a Claude Tag Bundle's GitHub repository lists from code, yet it doesn't open every Bundle to updates. Some Bundles stay beyond the reach of the Claude Tag API (beta, Claude Enterprise organizations only). Adding or removing a repository on one of them, like any other edit, has to happen in claude.ai. These are the Bundles that the API can't change.